The finance lead at a hotel-review aggregator asks why summarizing two million guest reviews costs so much, given that the summaries only refresh weekly. The developer currently sends each review to Claude one call at a time.

Work that can wait suits the Message Batches API, which accepts many Messages requests together and processes them asynchronously. Everything run this way is billed at 50 percent of the standard Claude API prices, and the discount covers input tokens and output tokens alike.

Batch prices are written per MTok, short for one million tokens. A rate of $5 / MTok therefore means $5 for each million tokens, so 3 million tokens at that rate cost $15. The trade-off is timing: most batches finish within 1 hour, and a batch expires if processing does not complete within 24 hours.